**Q: Does matter-workspace decide where drafts get saved, or when reading across clients is OK?**

It decides neither. The matter-workspace skill in the regulatory-legal plugin, from the anthropics/claude-for-legal repository, is a thin file-management layer for keeping client matters separate. It does not auto-route outputs. It tells the substantive skill, the one doing the legal work, which folder is active, and that skill decides where to write and what to put there.

The matter-workspace skill also makes no judgment about whether reading across matters is appropriate. It reads the `Cross-matter context:` flag in the practice-level CLAUDE.md, which is `off` by default and can be set to `on`, and it obeys that flag.